# How to take a read-only inventory of Claude project tags

An inventory answers three questions about a Claude organization: which tag keys exist, which values their lists hold, and which tags each project carries. Four read endpoints of the Admin API for project tags (beta, header `ce-project-tags-2026-10-09`) cover this. Their paths sit under `https://api.anthropic.com/v1/organizations/apps`.

1. **Open with List Project Tag Keys.** Send `GET /project_tag_keys` first in every run. A `404` error on this request means the run should stop there.
2. **Look up a single key when needed.** Get Project Tag Key is `GET /project_tag_keys/{project_tag_key_id}`.
3. **Take `allow_any_value` from this run only.** An organization owner can switch that setting at any time, so a copy saved from an earlier run shouldn't be reused.
4. **Collect values.** List Project Tag Values is `GET /project_tag_keys/{project_tag_key_id}/values`.
5. **Read each project.** Get Project Tags is `GET /projects/{claude_project_id}/tags`. The project ID is an opaque string: pass it along exactly as you have it, without parsing or reformatting it.

In Python, the last path is a plain substitution:

```python
BASE = "https://api.anthropic.com/v1/organizations/apps"
url = f"{BASE}/projects/{claude_project_id}/tags"
```

**Store the text as returned.** If the inventory will later drive updates, don't lowercase or normalize it. A name sent in `tags` must match a tag key's `key` exactly, case included, so `Region` doesn't match a key named `region`. The API compares values with the same strictness, and identical-looking text in two Unicode forms counts as two values. Folding case or Unicode form in the inventory could merge entries that the API keeps apart.